# How to prepare profile-managed Claude Desktop devices for an Enterprise Admin Console organization

Use these steps when your Claude Desktop devices carry a managed profile or registry policy and users can sign in to an organization that uses the Enterprise Admin Console.

1. **Decide whether devices may move.** A device adopts the console's configuration when its user signs in to such an organization and chooses it. Setting `forceLoginOrgUUID` in a machine-scoped profile to your Claude organization's ID keeps users from moving to another organization's console by signing in.

2. **Find devices that used the console before their profile arrived.** If the user hasn't signed out since, the device returns to the console at its first launch on Claude Desktop 2.37337.0 or later. There is no prompt and no new sign-in, and an expired stored sign-in doesn't stop it. To block this, add `disableDeploymentModeChooser` to the profile before devices update. `forceLoginOrgUUID` blocks it only for organizations that the key leaves out.

3. **Copy your SSH settings into the console if you allow the move.** The profile's or bootstrap server's `sshHostAllowlist`, `sshConfigs`, `disableDesktopLocalSessions`, `sshTransport`, `sshClientPath`, and `sshHostSandboxUnavailable` all stop applying, and leaving a key unset in the console doesn't preserve the old value.

4. **Recheck local Code sessions.** After the move, the console's `disableDesktopLocalSessions` applies together with the value in Claude Code's managed settings on the device. At a launch, before the console's configuration downloads, local sessions stay off if the last download turned them off.

5. **Verify the Windows client.** If the console supplies `sshClientPath` to Windows devices, the named client connects only if it is Microsoft's OpenSSH. Combined with `sshTransport` set to `system-openssh`, any other client makes SSH connections fail.